**Q: When Claude Code runs several tools in parallel, my hook fires once for each. I'd like it to run a single time after they're all finished. Possible?**

Attach it to `PostToolBatch`. This Claude Code hook event fires after a full batch of parallel tool calls resolves, and before the next model call. By then every call in the batch has resolved, and the model has not yet been called again.

The repeated firing you see is expected if the hook sits on `PostToolUse`, which fires after each tool call that succeeds. For work that makes sense only once the whole group is done, such as a check that spans several edited files, `PostToolBatch` matches the timing you described.